A language-tutoring company is picking a model for lessons that continue in one conversation for a whole term. The team wants the server to condense old lessons as the history grows, and it needs to know which models can do that before committing.

On the Claude API this feature is compaction, a beta that automatically summarizes earlier context server-side when input tokens reach a trigger (150K by default). These models support it:

- Claude Fable / Mythos 5, 5.1 and 5.2
- Claude Opus 4.6 and later
- Claude Sonnet 4.6 and later

Both `claude-opus-5-6` and `claude-sonnet-5-6` fall inside those ranges, so either suits the tutor. An Opus or Sonnet version older than 4.6 is outside the supported list, and the list names no Haiku model.